A developer opening a new project on the Claude API, with no special demand for minimal latency or minimal price, needs a sensible first model to test. The usual choice is the model designed for long-running agentic coding and for knowledge work, since the majority of workloads start there. That model is Claude Opus 5.6, identified as `claude-opus-5-6`.